**Design note: a nightly job that reapplies Claude Tag Bundle configuration**

**Goal.** A scheduled job reads a configuration file and brings Claude Tag Bundles in line with it. It calls the Claude Tag API, which is in beta (`experimental-claude-tag-2026-10-21`) and limited to Claude Enterprise organizations. The job sends many of the same requests every night, so the design depends on how repeats behave.

**State to keep.** An attachment is a Bundle target (`beta_claude_tag_bundle_target`, on `beta/organization/claude_tag/bundles/targets`): one Bundle on one Slack channel or Slack workspace. The job stores the Bundle ID next to each target ID. The target object lacks the Bundle's ID, and requests for the target require both.

**Attachments.** The job sends every desired attach without checking first. No duplicate can result, since a Bundle attaches to a channel or workspace at most once and a repeat returns `200` with the existing target. A repeated detach returns `404`, so the job expects that status when it retries a detach that already succeeded.

**Instructions.** The file maps to the `instructions` field of Update Bundle (`Instructions` in C# and Go) as follows:

| File says | Job sends | Effect |
| --- | --- | --- |
| Text | The text | Replaced, untrimmed |
| Clear | An empty string | Cleared |
| Unmanaged | No field | Unchanged |

The job avoids `null`, which also clears, because some clients omit it.

**Validation.** Updates return `400` for more than 10,000 UTF-8 bytes, for non-empty text with no visible character, or for hidden characters (tabs, line feeds, and carriage returns are allowed). Resending text identical to the stored value skips the visible and hidden checks.